**Advertising a code review prompt over MCP**

Suppose a Model Context Protocol (MCP) server offers a prompt titled "Request Code Review" that takes one mandatory argument, wants its listing treated as fresh for 600000 milliseconds, allows any client or intermediary to cache it, and may have more prompts to return. The JSON below expresses all of that under specification 2026-07-28 as a successful response to `prompts/list`.

```json
{"jsonrpc": "2.0", "id": "list-prompts-example", "result": {
  "resultType": "complete",
  "prompts": [{
    "name": "code_review",
    "title": "Request Code Review",
    "description": "Asks the LLM to analyze code quality and suggest improvements",
    "arguments": [{"name": "code", "description": "The code to review", "required": true}],
    "icons": [{"src": "https://example.com/review-icon.svg", "mimeType": "image/svg+xml", "sizes": ["any"]}]
  }],
  "nextCursor": "next-page-cursor",
  "ttlMs": 600000,
  "cacheScope": "public"
}}
```